A print shop supervisor wants to hire someone who takes responsibility, but he struggles to say what separates a dependable worker from an outstanding one. The job-post-builder skill in Anthropic's small-business plugin offers example scoring anchors, meaning descriptions of behavior tied to scores on a 1–5 scale, for the competency Ownership & Accountability:

- **5:** The candidate proactively identified a problem no one asked them to solve, drove it to resolution, and documented learnings for the team.
- **3:** The candidate followed through on assigned work reliably and flagged risks early, but didn't typically expand scope independently.
- **1:** The candidate waited for direction, and their examples were vague about their personal contribution versus the team's contribution.

By these anchors, the supervisor's dependable worker who stays within assigned tasks scores a 3, which the rubric labels "Meets bar."